**Decision guide: data handling options for a Claude Code deployment**

Start from the baseline. On Team, Enterprise, Claude API, and cloud provider plans, Anthropic does not use your code or prompts to train models. Retention and compliance posture are set by the API provider you chose, such as Claude for Enterprise or Amazon Bedrock.

*If you need Anthropic not to keep session content,* look at Zero Data Retention (ZDR). With ZDR, the prompts and model responses from Claude Code sessions are not stored by Anthropic once the response is returned. The exception is storage needed to comply with law or combat misuse. ZDR is offered to qualified accounts on Claude for Enterprise.

*If your Claude for Enterprise organization has HIPAA enabled,* the HIPAA configuration is the relevant setup. Expect fewer features: some Claude Code features are turned off, and others are off by default.

*If you need request-level audit logging, or want to route traffic by data sensitivity,* Anthropic recommends a gateway placed between developers and your provider. A self-hosted Claude apps gateway writes a per-request audit log that carries identity from your identity provider (IdP). Another LLM gateway is also an option.

The last two choices conflict. Any session that passes through a gateway is ineligible for the HIPAA configuration, so an organization that depends on that configuration should check how developers sign in and connect before adding a gateway.